To switch off a skill that you made or uploaded, or to switch it back on, use the skills list in Claude Desktop for Claude for Government. To remove such a skill, open it and delete it. These controls apply to skills you created or uploaded yourself, a skill being instructions that Claude loads when a task matches. The list is at **Plugins > Skills**, or at **Customize > Skills** if you run an earlier version of Claude Desktop.